**`usage.server_tool_use` in a Claude Managed Agents session**

`server_tool_use` holds the cumulative usage of server-executed tools across all turns of a Claude Managed Agents (beta) session. It is an optional, nullable object under `usage` in the session returned by Create Session (`POST /v1/sessions`). `web_fetch_requests` counts server-executed web fetch requests, and `web_search_requests` counts server-executed web search requests. Until server-tool tracking is available for the session, the object is absent.

```json
"server_tool_use": {
  "web_fetch_requests": 0,
  "web_search_requests": 3
}
```